**How to confirm that SDK-based compaction is working in a Python agent**

These steps apply to an agent that uses the Anthropic Python SDK (0.74.1 or later) with `compaction_control`, the parameter that makes the SDK replace the conversation history with a Claude-written summary once a token threshold is passed. The approach is meant for older models or for summarizing with a cheaper model, while Opus 4.6 users are advised to use server-side compaction. The figures come from the Claude Cookbook ticket demo of November 24, 2025.

1. **Log input tokens and message count on every turn.** A decrease in the message count identifies a compaction.

2. **Look for a sawtooth pattern.** Per-turn usage should rise, fall after a compaction, and rise again, not grow linearly. The reduction appears on the turn following the event. In the demo, input stood at 1,774 tokens on turn 17, climbed to 4,914 by turn 24, and restarted at 2,077 on turn 25.

3. **Check that input stays bounded.** Each compaction resets input tokens, which keeps them from building to 100k+ as further tickets are processed.

4. **Read each summary for learned knowledge as well as progress.** The demo's summaries kept key knowledge base facts (a 100MB maximum upload, for instance), recorded what was missing (no shipping information was found), noted which teams took which kinds of ticket, and stated the work still to do.

5. **Inspect the final answer.** With `message` holding the agent's last response, print its text:

```python
print(message.content[-1].text)
```

In the demo this output listed all five tickets as completed, each with the team it had been routed to, ending with TICKET-5 sent to logistics-team.